**Prompting worktree-isolated subagents in Claude Code**

A worktree-isolated subagent is a Claude Code subagent whose frontmatter contains `isolation: worktree`. Once such an agent is defined, the user can request parallel work in natural language. A sample prompt reads: "Migrate all sync IO to async. Batch the changes and launch 10 parallel agents with worktree isolation. Each agent should test its changes end to end, then put up a PR."